`serve: false`, placed under `risk_detection` in the settings file of self-hosted Claude Managed Agents, has a side effect on paused agents. It turns off risk detection, the session review feature, on the server, and from then on the console cannot resume an agent that was paused. Have an administrator click **Resume** on each paused agent that should run again, and apply the settings change only after that.